Messages on a furniture marketplace's job queue are sometimes delivered twice, so a worker that removes entries from a Claude Tag Bundle occasionally runs the same removal again. The second attempt reports "not found" and pages the on-call engineer.

That alert is noise. With the Claude Tag API, in beta for Claude Enterprise organizations, repeating a `DELETE` is safe and returns `404` because the first call already removed the resource. The worker can count a `404` on a redelivered delete as finished work.

Credentials need one more thought. A Bundle credential's ID, which starts with `apc_`, also returns `404` once a person has replaced that credential's secret in claude.ai. A `404` on a stored credential ID therefore doesn't prove that the worker's own delete caused it, and the worker shouldn't draw that conclusion from the status alone.